**When a shorter answer loses something needed**

A response can get faster and worse at once, because the tokens that were cut may have held information the task depended on. Timing alone does not show this loss; running the change against an eval, which tests quality on the application's tasks, does. On the Claude API this check applies to any output shape, the prescribed response format used to reduce output tokens.